Adding a Foundry resource to a private network is how you restrict network access to Claude in Microsoft Foundry. The private network in question is an Azure Virtual Network. The step applies to the resource, the upper level of Foundry's hierarchy that holds security and billing configuration and contains your Claude deployments. It is optional and not required for provisioning.